Claude Platform is the setting that Anthropic's related Enterprise Frontier Safeguards (EFS) pages describe. A platform serving Claude to end customers on Amazon Bedrock reads those pages with five changes:

1. A workspace with EFS on becomes the end customer's project.
2. A workspace without EFS becomes requests sent without a project.
3. Storage is set up through AWS.
4. Safety Cases, raised when automated review finds possible misuse, come only as files.
5. Alerts for new Safety Cases use S3 event notifications.